**Q: We're a small shop with no HR system. I assume leave tracking in the claude-for-legal employment-legal plugin just won't work for us?**

It will work, with manual upkeep. Your answer to the HRIS (human resources information system) question during cold-start setup feeds two skills, /leave-tracker and /log-leave. If legal has HRIS access, the tracker pulls leaves automatically. Without that access, the tracker runs off a local register file that you update yourself.

After setup, add any leaves that are currently open to the register with this command:

```
/employment-legal:log-leave
```

Lacking an HRIS therefore changes where the tracker gets its data, and you become responsible for keeping the register current.